A developer connecting a warehouse inventory assistant on Azure to the Claude API has decoded the token his app receives and sees a list of three-letter fields. He wants to check them against a known-good example.

For Workload Identity Federation (WIF), a v2.0 Microsoft Entra ID token for a managed identity carries these claims:

```json
{
  "iss": "https://login.microsoftonline.com/<TENANT_ID>/v2.0",
  "sub": "9f8e7d6c-1a2b-3c4d-5e6f-...",
  "aud": "<APP_ID>",
  "oid": "9f8e7d6c-1a2b-3c4d-5e6f-...",
  "tid": "<TENANT_ID>",
  "azp": "<IDENTITY_CLIENT_ID>",
  "ver": "2.0",
  "exp": 1775527120
}
```

`iss` is the tenant-specific issuer and `tid` is the tenant ID. `sub` and `oid` are identical and hold the managed identity's object ID. `aud` is the client ID of the app registration that represents the Claude API audience, while `azp` is the client ID of the calling identity. If his `ver` reads `1.0`, the claim names and values differ from this example.